**Getting Claude Code to treat AGENTS.md as instructions**

A project may keep its instructions in `AGENTS.md` rather than `CLAUDE.md`. Claude Code can read such a file just as it reads `CLAUDE.md`, and four modes decide how: `claude-md-or-agents-md` (the default), `claude-md`, `claude-md-and-agents-md` and `managed-only`. All four are values of one option, `instructionFiles`. That option belongs to agents-md, a plugin built into Claude Code whose source is published in the `mods` folder of the anthropics/claude-code repository.